Hostinger Connector is a plugin in the Claude marketplace for working with Hostinger services directly from Claude Code. It lets a user deploy, manage and monitor those services while staying in the coding environment. With it, the user can ship sites and apps, handle domains and DNS, run WordPress, and operate VPS servers (virtual private servers), all without switching away from Claude Code.